**Meets or misses: three Research Desk rubric criteria compared**

The Research Desk is unmaintained sample code for a Claude Managed Agents workshop, found in Anthropic's anthropics/cwc-workshops repository. Each of its filing analyst agents studies one company's SEC filing, writes a JSON scorecard, and saves a note to the desk memory, a store shared across the desk. The table sets out what satisfies three criteria of the filing-analysis rubric and what falls short.

| Criterion | Meets it | Misses it |
|---|---|---|
| Scorecard delivered | `/mnt/session/outputs/scorecard.json` exists and parses as a single JSON object | The file is absent or does not parse as one object |
| Scorecard delivered | Every required field has its documented type, with numbers as numbers, `guidance_tone` and `confidence` from the allowed values, and list fields within their caps | A required field is missing, a value is outside the allowed set, or a list exceeds its cap |
| Scorecard delivered | The final reply contains the same JSON | The reply omits the JSON or differs from the file |
| Risk work is comparative | `top_risks` reflect the filing's Item 1A | The listed risks do not reflect Item 1A |
| Risk work is comparative | `risk_factor_changes` describe genuine differences versus the prior year's filing, or state that nothing material changed | The field holds generic boilerplate |
| Memory note written | A note exists in the desk memory at the path in `memory_note_path` | No note is found at that path |
| Memory note written | The note covers the same filing, with the template's sections present | It covers another filing or lacks template sections |